**Isn't it fairer to count every failed run as 0? Users of our Claude app don't care why a request failed, so the eval shouldn't either.**

That contaminates the headline number, because infrastructure failures get mixed in with the model's real answers. An eval runner has to tell infra failures apart from model failures. Check how yours handles each of these:

- a timeout
- an API or rate-limit error that persists after retries
- an unparseable output
- a response cut off at `max_tokens`
- a tool that threw
- a grader that itself failed

Silently scoring any of them as 0 alongside real answers corrupts the result. The reverse default is no safer: silently scoring them as a pass contaminates the headline too.